**`SDKControlReloadOutputStylesResponse`**

`SDKControlReloadOutputStylesResponse` is the return type of `reloadOutputStyles()` in the TypeScript Agent SDK. Its single field, `available_output_styles`, is an array of strings holding the names of the output styles that are available after the reload. Both built-in styles and custom styles are included in that one list.

```typescript
type SDKControlReloadOutputStylesResponse = {
  available_output_styles: string[];
};
```